# Anthropic's Guidelines for Organizations Serving Minors: Scope and Rationale

Anthropic publishes guidelines for organizations that give minors the ability to interact directly with products incorporating Anthropic's API or APIs. The deciding condition is direct interaction. A homework helper in which students type questions and read the replies is the kind of product that the guidelines address.

The guidelines rest on the recognition that children have unique vulnerabilities and needs in digital spaces. Their purpose is to create a safer digital environment and to mitigate risks. Organizations within scope should put safeguards in place in three areas:

1. **Additional technical measures**, which are safety features added to the product.
2. **Regulatory compliance**, which concerns child safety and data privacy regulations.
3. **Disclosure requirements**, which concern what users are told about the system they are talking to.

In the first area, the design work falls to the organization. A product that serves minors should have extra safety features tailored to its particular use case. The reasoning is practical: the organization that builds the product is best situated to understand the specific ways its end users may interact with it. A reading tutor and a storytelling game may both be built on Anthropic's API, yet children may use them in different ways, and each builder is the party closest to those patterns.

The third area is worded more firmly than the call for technical measures. Organizations must disclose to their users that they are interacting with an AI system rather than a human. A young user of the reading tutor or the storytelling game has to be told that the replies come from AI.